**Q: When the initiating-coverage skill finishes the charts, I should expect one zip and nothing beside it, right?**

Right. The sole deliverable of Task 4 (Chart Generation) in the initiating-coverage skill, from Anthropic's financial-services repository, is `[Company]_Charts_[Date].zip`. Inside are all 25-35 chart files and a `chart_index.txt`. The chart files follow a numbered naming pattern:

```
chart_01_description.png
chart_02_description.png
```

The index travels inside the zip, and the skill tells Claude to deliver that one file only, with no completion summaries, no separate chart lists and no extra documents.